Error logs for a recording-studio booking assistant show a pattern. Bursts of 400 responses hit conversations already in progress, and they line up with the days when the calendar vendor releases new server versions.

One cause fits that pattern when the app uses the MCP connector (beta), the Messages API feature for remote Model Context Protocol (MCP) servers. A server can change its tools at any time. If the tool list is unpinned and changes during a conversation, the next request can fail the API's prefix check on thinking blocks and receive a 400 error.

Pinning the list (beta) removes this cause. Use either `mcp-client-2026-09-15` or `mcp-client-2026-11-21` as the single MCP beta header, provided your platform accepts it. Then send assistant messages back unchanged with that same header, or copy the recorded tools into the `tools` field of the `mcp_toolset`.